When a Kubernetes service can't be reached, the things to look for are missing endpoints and a wrong selector, using these commands; the fix is confirming that pod labels match the service selector.

```bash
kubectl get svc
kubectl get endpoints
```

When pods won't start, this command can reveal image pull errors or resource constraints, which are addressed by verifying the image name or increasing resources.

```bash
kubectl describe pod <name>
```

Both procedures are taught in the Kubernetes Operations example skill of plugin-dev's enterprise-devops sample plugin, in anthropics/claude-plugins-official.